Whenever a delivery-route planner's long request stopped while Claude Opus 5.6 was still reasoning, its developer saw a reasoning fragment with no signature. Assuming corruption, she wrote code that threw the work away and started over.

The fragment isn't corrupt. Her requests to the Claude API enable Resumable Messages, a beta feature (header `resumption-2026-10-08`) under which a turn can pause and be continued with a token. With it enabled, a `thinking` block that is still incomplete has no signature. The signature arrives when that block completes.

Her restart logic can go. If the paused response has a token, the planner continues the turn with it:

```json
"resumption": { "type": "enabled", "token": "Er0BCkYIBxgC..." }
```

Any check for a signature belongs on `thinking` blocks that have completed, and an unsigned incomplete block is the expected state during a pause.